The consult rate is how often an executor model calls its advisor model through the Claude advisor tool (beta). An unconsulted advisor cannot help, so measure this rate on your own tasks. In Anthropic's GPQA Diamond runs, Claude Haiku 5.5 and Claude Sonnet 5.5 never consulted their Claude Opus 5.5 advisor; scores stayed within run-to-run noise while cost per question rose 12% and 25%. On Chartography, Claude Opus 5.5 at `low` effort consulted a Claude Fable 5.1 advisor on 1 of 300 tasks and scored 7 points below the executor alone.